**Seeing which development channels a Claude Code session was given**

To check which custom channels you passed when starting Claude Code, look just beneath the startup banner. Dim text there names them, says their messages inject directly into the session, and explains that restarting without the flag stops this. With a bare MCP server called `webhook`, the line is `Channels (experimental) messages from server:webhook inject directly in this session · restart without --dangerously-load-development-channels to stop`. A channel is an event-pushing MCP server (research preview), and this notice appears after launching with `--dangerously-load-development-channels`.